A tester runs an hour-long recording on Windows and stares at the console, wanting signs that sound is still flowing, plus a summary when the run ends.

The `AudioCapture` class in the Zoom plugin's "Raw Audio Capture" example, from Anthropic's knowledge-work-plugins repository, prints both for Zoom Video SDK audio. On the first callback, `OnMixedAudio` logs the sample rate and channel count and stores them. It increments `m_sampleCount` once per callback, so the number counts callbacks even though the log labels it "Audio samples", and it logs progress every 500 callbacks:

```cpp
m_sampleCount++;

if (m_sampleCount % 500 == 0) {
    std::cout << "Audio samples: " << m_sampleCount << std::endl;
}
```

When the object is destroyed, the `AudioCapture` destructor locks the mutex, closes the file if it is open, and prints the count, the sample rate in Hz and the number of channels.